**Q: With async tools on in Claude Managed Agents, the agent still calls tools directly and just doesn't block, correct? And I'd guess only custom tools can run in the background.**

Both guesses are off. In a session with async tools (beta), the agent can't call its built-in, MCP or custom tools directly. It writes short scripts that make the calls, and Anthropic's servers execute those scripts. The background behavior isn't limited to custom tools either: calls to built-in tools, MCP tools and custom tools can all run while the agent continues. A script does the waiting, which leaves the agent free to reply to a message or start more scripts.